**What happens to our users if our Inference hooks server goes down for a while?**

Inference hooks, the Claude Enterprise feature that holds requests for an allow or deny verdict from your AI security server, has a circuit breaker for this case. Sustained webhook failures attributable to your server trip it, and a trip stops enforcement. Anthropic no longer contacts the server, and your **Failure handling** choice decides the outcome of every request that would have been inspected.

The impact on users therefore depends on that setting. If you selected **Block the request**, people in your organization are blocked for as long as the breaker stays tripped, and they get through again only once it resets.